Priya runs platform engineering at a logistics company. Her team has retired an old deployment pipeline, and the non-human identity it used in their Claude organization is still around. She wants to retire that identity too.

The Claude API calls such an identity a service account, and its beta organization endpoints include Archive Service Account for this job. The call is a POST with one path parameter, `service_account_id`, a string holding the ID of the service account to archive:

```
POST /v1/organizations/service_accounts/{service_account_id}/archive
```

For an account with the ID `svac_01SDCCSbTxrXDpWc1phhtcfK`, Priya puts that value in place of `{service_account_id}`. She authenticates with an OAuth access token that has the `org:admin` scope, because Admin API keys are not accepted. Any live (non-archived) federation rule that still targets the account causes a 400 rejection, so she deals with those rules first.